Shift rosters at a bus depot involve rest rules, route qualifications and holiday swaps, and the Rust developer automating them wants Claude to work harder on each one. She searches the methods of `ThinkingConfigAdaptive` for the control she needs.

That control is the effort level, and the Claude API's Rust SDK (the beta `anthropic` crate) places it in the output config, not the thinking config. She builds an `OutputConfig`, gives it an `EffortLevel`, and passes it to the `output_config` setter:

```rust
use anthropic::types::messages::{EffortLevel, OutputConfig};

let params = params.output_config(OutputConfig::new().effort(EffortLevel::High));
let message = client.messages().create(params).await?;
```

Here `params` is a `MessageCreateParams` for `claude-opus-5-6`, and `client` comes from `Client::from_env()`. The call can be chained after `.thinking(...)` on the same params, since the two are separate setters. Which effort settings are accepted varies by model, so a change of model calls for a check.